**`external_key.failed` and `external_key.recovered`**

`external_key.failed` and `external_key.recovered` are event types of organization webhooks on Claude Platform, added November 16, 2026. Organization webhooks are in beta. The platform sends `external_key.failed` when an organization's key management service keeps refusing a customer-managed encryption key. It sends `external_key.recovered` when the key works again.